When the shell commands in a Claude Cowork task can contact `anthropic.com` and `claude.com` hosts and nothing else, that matches the most restrictive network setting: the internet switch is off. Individual plans label this switch **Use the internet while making files**, in **Settings > Capabilities**. On Team and Enterprise plans the admin controls it for everyone as **Allow network egress**, in **Organization settings > Capabilities**.